**`status` and `rating` while an attestation is out of effect**

`status` and `rating` in the Claude Compliance API Security posture response ignore an attestation that is not in effect: both read as they would with no attestation. A manual control falls back to the rating `not_attested`, and an automatic control with a failing check to `failed` or `review`, rated `failed`. The `attestation` field depends on the kind. A kind that the response normally shows is still present, with a `state` other than `in_force` or `null`. A kind that it leaves out, such as Failed (`control_failed`), remains `null`.